Realized Gains & Losses, API type `EXTENDED_RAW_TRANSACTIONS`, is the TRES Finance report that the tres-report-advisor skill recommends for tax filing or capital gains. The skill is part of the TRES Finance plugin for Claude Code. The report has realized gains per transaction, and its Summary Per Year tab gives annual totals. If the auditor needs lot-level detail, the skill adds the Cost Breakdown report to the recommendation.